**`clear_at: "next_user_message"` and its non-beta alternative**

`clear_at: "next_user_message"` makes a system message turn-scoped, and it is a beta feature of the Claude API. Appended after the tool results, such a message delivers a per-turn reminder while preserved thinking, which requires an unchanged history before replayed `thinking` blocks, stays valid. Without the beta, use a text block positioned after the `tool_result` blocks. In both forms, every earlier copy remains in place. On Claude Sonnet 5.5, do not send either one after every tool result.